**Q: I've been running coding agents on my laptop and it all slows to a crawl once I start a couple of them. A friend mentioned that Cursor's Code with Claude session on cloud agents talks about this. What does it say is wrong with running agents locally?**

The description of that session, "Giving coding agents their own computers: how Cursor built cloud agents," says local agents hit a ceiling and names three reasons. They compete for the resources of the developer's machine. They can't verify their own work. They also bottleneck at one or two tasks at a time. Cursor's response, presented by Alexi Robbins, was to give every agent its own isolated virtual machine.